Because the tone, marking and timing of a demand letter turn on the particular dispute, and a solo lawyer is always the one who signs, Anthropic's litigation-legal plugin sets no practice-wide default for a solo's demand posture. Those choices are made matter by matter, and Claude raises them at drafting time through `/litigation-legal:demand-intake`. This is why the solo house style step of `/cold-start-interview`, in the claude-for-legal repository, marks demand-letter practice as "not asked here."